**Q: Solo user. Steps to get ToolUniverse into Claude?**

ToolUniverse, the integration that gives Claude 600+ vetted scientific tools, installs as a desktop extension from inside the Claude Desktop App:

1. Download the Claude Desktop App.
2. In the app, open Settings > Extensions.
3. Click "Browse extensions".
4. Click "ToolUniverse".
5. Click "Install".

Members of a Team or Enterprise organization follow these same five steps. If that organization restricts extensions with the Desktop Extension Allowlist, an Organization Owner has to add ToolUniverse for the team first.